**Q: Our team shares one US-pinned agent in Claude Managed Agents. I need a single run on global inference. Do I have to edit the agent and change it back?**

No edit is needed. Pass an `agent_with_overrides` object to `sessions.create` and override `model`. In Python (`anthropic>=0.121.0`), where `client` is `anthropic.Anthropic()`, `agent_id` is the shared agent's id and `env` is your environment:

```python
override = client.beta.sessions.create(
    agent={
        "type": "agent_with_overrides",
        "id": agent_id,
        "model": {"id": "claude-sonnet-5-5", "inference_geo": "global"},
    },
    environment_id=env.id,
    betas=["managed-agents-2026-04-01"],
)
```

The override replaces the model config for that session only, and the agent resource stays untouched. Two rules still apply: the workspace's `allowed_inference_geos` must allow the geo you choose, and the members of a multiagent roster must all still agree on geography.